Amazon Bedrock enabled SK Telecom (SKT) to serve its custom models and to scale resources rapidly, ensuring a stable launch of large-scale large language model (LLM) services, according to Anthropic's case study on SKT's use of Claude. The same case study credits close collaboration between AWS and Anthropic with facilitating swift issue resolution and an efficient deployment process.